**Why tool-using agents get expensive on the Messages API**

An agent built on Claude's Messages API sends everything again on every request. Each one carries the tool definitions, the system prompt, the user's question and every tool result gathered so far. All of that is billed as input tokens, so the agent pays for old tool results over and over, and its cost grows with each tool call.

The `usage` object on a response shows where the tokens go. In Python:

```python
resp = client.messages.create(...)
print(resp.usage.input_tokens, "input tokens")
```

A Claude Academy demo recorded in September 2026 on Claude Sonnet 5 (`claude-sonnet-5`) printed this count for a classic loop, in which each response asks for one tool call. The first request held 606 input tokens. Request 37, which also carried 36 earlier tool results, held 47,905.

Two features reduce the bill, and each attacks a different part of it.

Programmatic tool calling deals with tool results. Claude writes a script that calls your tools, the code execution tool runs that script in a container, and only what the script prints reaches Claude. In the same demo, a question needing 41 tool calls cost $2.29 in tokens in the classic loop and $0.0667 with programmatic tool calling. Those are September 2026 prices, code execution time is billed separately from tokens, and newer models may give different results.

Prompt caching deals with content that repeats, such as tool definitions. The API stores the prefix of a request, meaning everything up to a cache point that you mark, and reading that prefix again costs far less. Marking the last tool caches the whole list:

```python
TOOLS[-1]["cache_control"] = {"type": "ephemeral"}
```

Any change to a tool definition loses the whole cache.